**Q: Projects are linked in the Verification Portal. How do we get cleared to offer EFS on Google Cloud?**

Ask your Anthropic account team to approve your organization as an Enterprise Frontier Safeguards (EFS) platform. For EFS (beta) on Claude models on Google Cloud (Google managed), this request comes after linking. Give the team three things:

- your organization's name
- whether you'll use your own encryption key
- the number of each project that will call Claude with EFS

They need the project number, which you can look up from the project ID:

```bash
gcloud projects describe PROJECT_ID --format='value(projectNumber)'
```

When the account team asks, accept the EFS terms for customer use.